"What does the Start button actually send?" asks the product manager of a test-coverage reporting tool. The Java developer has a GitHub-connected agent, a place for it to run and a stored login, and she is writing the call that ties them together.

That call is session creation in Claude Managed Agents (beta). For an agent that uses an MCP server, an outside tool server such as GitHub's, the Anthropic Java SDK pattern is `client.beta().sessions().create(...)` with four builder calls:

```java
var session = client.beta().sessions().create(SessionCreateParams.builder()
    .agent(BetaManagedAgentsAgentParams.builder()
        .id(agent.id())
        .version(agent.version())
        .build())
    .environmentId(environment.id())
    .asyncTools(BetaManagedAgentsSessionAsyncToolsEnabledParams.builder().build())
    .addVaultId(vault.id())
    .build());
```

`.agent(...)` names the agent by both its ID and its version. `.environmentId(...)` selects the environment. `.asyncTools(...)` receives the async-tools-enabled params object. `.addVaultId(...)` attaches the vault, which stores credentials for the MCP server's URL. The agent must already exist: it is created once during setup, and the button handler reuses the stored ID.